**I've just found the Synthflow plugin for Claude Code. What kinds of things would I actually type?**

The plugin's listing offers four example prompts for working with the Synthflow voice-agent platform:

- "Create a new inbound support assistant with a friendly tone that greets callers and routes billing questions to a human."
- "Pull the transcript and outcome of my last 10 calls and summarize the most common reasons people called."
- "Review the last 100 calls for my Appointment Booking agent and flag anything that went wrong."
- "Audit my workspace: which assistants have no phone number assigned, and which numbers are unused?"

They cover building an assistant, summarizing why people called, flagging problem calls and checking phone-number assignments.